# Decision guide: which files belong in a Claude Cowork skill?

A skill in Claude Cowork is a folder that teaches Claude a specific kind of work. It can hold instructions, assets, references and scripts in any combination. These questions help sort your material into the right type.

**Does it explain what the skill does, when to use it, or how to do it?**
It belongs in SKILL.md, the instructions file. Test the draft by imagining a new colleague reading it as a runbook: it should be specific enough for that person to do the work.

**Is it a raw material for the output?**
Make it an asset. Logos, brand templates, slide masters and fonts are assets, and the skill uses them to produce real-looking output.

**Does it show the standard to match?**
Make it a reference. Examples of good output, style guides, clause libraries and the past work you would hand a new teammate fall here. Claude learns from references what "good" means for this kind of work.

**Should this step happen identically every time?**
Make it a script, a small piece of code that Claude can run. A variance calculation, a structured comparison, a chart formatter and a doc reformatter are typical cases.

| Material | File type |
|---|---|
| When and how to run the process | Instructions (SKILL.md) |
| Slide master, font | Asset |
| Style guide, clause library | Reference |
| Chart formatter | Script |

**How many types do you need?**
As many as the work calls for. A lone SKILL.md file is perfectly fine for some processes. Other skills pair SKILL.md with a brand asset folder, and some use all four types. Include what needs to be included and nothing more.